Hoping to undo a stray change faster, the developer of a car-wash chain's pricing agent cut the worker's sync interval to 5 seconds. A shell command had altered the local copy of a look-only price list, and many syncs later the file is still wrong.

In Claude Managed Agents (beta), the worker in a self-hosted sandbox downloads each memory store and syncs it, but syncing alone doesn't revert a locally changed file in a store attached with `access: "read_only"`. The alteration lasts until one of two events occurs:

- That memory gets a new version in the store, and the worker's next sync overwrites the file with it.
- The worker finishes with the session and removes the directory.

Until then, the session works with the altered file. The store's own copy is unaffected, because the worker never uploads from a `read_only` store.